On Monday morning, the primary owner of a landscaping design company turns on the combined chat and Cowork setup for her Claude Team organization, and her designers start using it at once. That afternoon she checks the analytics dashboard, sees no matching activity, and considers flipping the setting off and on again.

Waiting is the right move. Usage from members with access to the new unified Claude experience is reported as Chat and Cowork unified, and new activity can take up to two days to show up in the analytics dashboard. A quiet Chat and Cowork unified page under Apps on Monday afternoon falls within that window, so she should look again on Wednesday. If a designer doesn't see the new experience itself, that's a separate matter, and the fix is to refresh the Claude app.